The website-research reference file (`small-business/skills/smb-onboard/reference/website-research.md`) belongs to the smb-onboard skill in Anthropic's Small Business plugin, published in the anthropics/knowledge-work-plugins repository. Claude is told to read it before fetching a business owner's site. The file sets a specific goal: the website should replace interview questions that the site already answers. It should not become an extra research phase layered on top of the onboarding interview, and onboarding as a whole should still finish in 15–20 minutes.